**Matching an admin goal to a Claude Code model setting**

Full control over model choice in Claude Code comes from using several keys together, each tied to one goal. To choose what a session opens on, use `model`. To limit the named models a user may switch to, write an `availableModels` list. To make Default respect that list, add `enforceAvailableModels`. To hold back a version that a list entry would let through, use `deniedModels` or `availableModelsMatch`. To decide what aliases such as `sonnet` and `opus` point at, set the `ANTHROPIC_DEFAULT_*_MODEL` variables, for example `ANTHROPIC_DEFAULT_SONNET_MODEL`.